A podcast host who interviews founders is researching where product ideas come from. She wants to know what first convinced one team that an AI model could write phone apps for people who cannot code.

For Vibecode, the platform that lets people build and publish apps from their phone through conversation with Claude, the starting point was an observation about the web. Anthropic's case study says the company's journey with Anthropic began when its founding team watched early Claude models, Sonnet 3.5 through 3.7, generate high-quality web applications.

The founders then reasoned by extension: if Claude could build for the web, it should be able to build for mobile too. The host can present the origin as those two steps, first the web results that the team saw from Sonnet 3.5 through 3.7, then the inference about mobile.